# Design Note: Keeping `claude-lock.json` Current in an `ant apply` Pipeline

The `ant` CLI's `ant apply` command (version 1.30.0 or later) manages only the Claude API resources recorded in its lockfile, `claude-lock.json`. Each CI run must therefore begin from the lockfile that the previous run produced. When that file misses the default branch, the following run recreates the new resources, including scheduled deployments, or refuses to apply if the earlier run had also updated a resource. Three parts of a GitHub Actions workflow guard against this.

**Ordering.** Applies run one at a time. The built-in protection is narrow: it stops a second run only for the same user, machine and lockfile. The workflow supplies its own ordering and always reads the tip of the branch.

```yaml
on:
  push:
    branches: [main]
    paths-ignore: [claude-lock.json]
jobs:
  apply:
    runs-on: ubuntu-latest
    concurrency: ant-apply
    steps:
      - uses: actions/checkout@v5
        with:
          ref: main
```

With `ref: main`, a run that waited in the queue gets its predecessor's lockfile commit. The `paths-ignore` entry keeps that commit from launching another run.

**Delivery.** The final step quits through `git diff --quiet claude-lock.json && exit 0` when nothing changed. Otherwise it runs `git commit -am "Update claude-lock.json [skip ci]"`, then `git pull --rebase`, then `git push`. The rebase absorbs commits that reached `main` while the apply was running.

**Permission to push.** Where a ruleset blocks direct pushes to the default branch, the push needs a GitHub App on the ruleset's bypass list, with the app's installation token set as `token` on `actions/checkout`.